A fetched PDF and a fetched text page are treated differently when a Claude Managed Agents agent has a size limit on what `web_fetch` brings back. Text is held to the limit as it enters context, whereas binary content, PDFs included, is left uncapped. The limit is the positive integer `max_content_tokens`, set on the `web_fetch` entry of the toolset:

```json
{
  "type": "agent_toolset_20260401",
  "configs": [
    { "type": "web_fetch", "name": "web_fetch", "enabled": true, "max_content_tokens": 20000 }
  ]
}
```